Before loading a file or stored memory into a Claude API conversation, ask two things about it. First, would the user expect Claude to trust it? If not, the content, starting with the very first version, goes only in a `tool_result` block. Second, who can edit it? Sole control by the developer is the condition for placing it in a system message. Content that the user expects Claude to follow may be sent in a user message.